**Shape and scope of `modelSettings`**

`modelSettings` in Claude Code is an object that maps a model name to that model's options. It is unset by default and is valid in user, project, local, or managed settings. An entry may hold any of three fields: `effortLevel` (`"low"`, `"medium"`, `"high"`, or `"xhigh"`), `maxEffortLevel` (the highest effort level the model may run at), and `autoCompactWindow` (v2.1.288 or later).

```json
{
  "modelSettings": {
    "claude-opus-5-5": {
      "effortLevel": "medium",
      "autoCompactWindow": "auto"
    }
  }
}
```